**Should I hash email plus course title to identify a Claude Academy enrollment across runs?**

*I assumed the returned identifier changes whenever the record does.*

It doesn't change. An enrollment from the Admin API keeps its `id` when it's updated, so that value is what you match against the records you read earlier. C# and Go expose it as `ID`, and Java as `id()`. Your hash would be weaker, because email addresses and course titles can both change.

Matching on `id` also handles repeats: the `updated_at_gte` filter, used to read only what changed since a given time, can return enrollments that haven't changed, and their `id` shows you already have them. The endpoint is limited to Claude Enterprise organizations without HIPAA readiness enabled.